A freelance operations consultant is helping a client decide whether to connect an AI assistant to the Monk Finance Platform. The client wants a complete inventory of what the connection offers before committing.

The consultant turns to the Monk MCP server, which lets AI assistants connect directly to a Monk instance. Its Claude marketplace listing, at claude.com/marketplace/plugins/monk, names ten tools:

```
get_customer
get_invoice
get_invoice_conversation
list_ar_conversations
list_customer_balances
list_customers
list_invoices
list_organizations
get_customer_by_stripe_id
get_customer_activity
```

Five of the names begin with `get_` and five begin with `list_`. Going by the names, they cover customers, invoices, conversations and organizations. The listing describes them as tools for querying and interacting with a user's data, so the consultant can hand over these ten names as the inventory.